**Q: If I give each line on my chart its own color, that's enough to tell them apart, right? I'm using Anthropic's Data Analyst plugin and wondered whether Claude would see it that way.**

No. The data-visualization skill in the Data Analyst plugin, kept in the GitHub repository anthropics/knowledge-work-plugins, tells Claude never to rely on color alone to distinguish data series, meaning the separate lines, bars or groups plotted on one chart. The rule comes under the skill's guidance on color blindness.

The skill names three things that can be added alongside color: pattern fills, different line styles (solid, dashed, dotted), or direct labels. On a chart with three lines, for example, one could be solid, one dashed and one dotted, so a colorblind reader can still follow each series.